Before sending a coupon to past customers, a potter who sells mugs and planters on Etsy stops on one worry. The planters cost much more to make than the mugs, and the same percentage off might hurt them far more.

The check-sale-profit skill in the Sale & Profit Check for Etsy plugin, listed in the Claude marketplace, answers this. It checks what an Etsy sale or discount does to profit, counted after Etsy fees and costs, and it works for one listing or for many. The potter can therefore test the coupon on a single planter or on the mugs and planters together. The skill is meant to be used ahead of time, before a seller runs a sale, a Black Friday promotion or a coupon, so the potter runs it on the planned percentage first and sends the coupon after seeing the result.